**Opening an MCP App in Claude's side panel with no click**

A server can ask Claude to place its MCP App's rendered UI, called a view, in the side panel before the user clicks anything. The request travels on the content item that `resources/read` returns for the view's `ui://` resource, next to `uri`, `mimeType` (`text/html;profile=mcp-app`) and `text`. MCP Apps SDK users put that item in `contents` from the read callback that they give to `registerAppResource()`. The setting is `preferredDisplayMode`, an extension that other hosts shouldn't be expected to read and whose place of declaration can change:

```json
"_meta": { "ui": { "preferredDisplayMode": "fullscreen" } }
```